# Reading current and older error wordings in the Claude Code VS Code extension

The Claude Code extension for VS Code is a wrapper: it launches a `claude` process and passes your messages to it. Some errors therefore come from the extension rather than from Claude Code itself. Two of them changed wording between releases, so an older bug report may describe the same problem in different words.

The first concerns startup. When the extension searches for the Claude Code copy bundled inside it and none matches the computer, it reports, for example, `The Claude Code program for this computer, the Linux (linux-x64) build, could not be found.` The message names the build the machine requires. A conversation can show it as `Claude Code couldn’t start. The program for this computer, the Linux (linux-x64) build, couldn’t be found. Try reinstalling the extension.` Releases before v2.1.290 printed `Unsupported platform: <platform>-<arch>. No compatible Claude Code binary found.` for this case.

The second happens after a message is sent. If the connection to the `claude` process ends without an error before the process has acknowledged or finished the message, the extension has no way to tell whether it was handled. It shows:

```text
The connection to Claude Code ended. Your message may not have been processed. Send it again.
```

Before v2.1.336, the text was `The connection to Claude Code ended before this message completed — it may not have been processed, so please send it again.`

Resending is the remedy for the ended connection, because the next message launches a fresh `claude` process that resumes the conversation. When the message keeps returning, run `claude` in a terminal in the same project. A failure that repeatedly ends the process usually shows up there along with its real error message.